A support engineer at a tutoring company gets a ticket: a new tutor's account was created this morning, yet scheduling fails. She wants to see, in code, whether that account has actually been activated.

The user-and-meeting creation example in the Zoom plugin (part of Anthropic's knowledge-work-plugins repository) reads a user's details with a GET request to `https://api.zoom.us/v2/users/{userId}`, authenticated by an `Authorization: Bearer <accessToken>` header, where the token is an OAuth access token:

```javascript
async function getUser(userId, accessToken) {
  const response = await axios.get(
    `https://api.zoom.us/v2/users/${userId}`,
    {
      headers: { 'Authorization': `Bearer ${accessToken}` }
    }
  );
  return response.data;
}
```

The returned data includes a `status` field. In the plugin's example, the polling loop calls this same function and treats `active` as the sign that the user is ready, so she can compare the tutor's `status` against that value.